# How a project changes the retention clock in Claude Desktop on 3P

Claude Desktop on third-party (3P) stores conversations on the user's device. By default, chats and tasks stay there until the user deletes them, except incognito chats. An administrator can turn on automatic deletion of idle sessions by setting `chatSessionRetentionDays` for chats and `taskSessionRetentionDays` for tasks, each to a number of days from 1 to 3650.

For chats and tasks inside a project, the app version decides which clock applies. From Claude Desktop 20.10192.0, they stay until nobody has used the project for the period, so some of them outlast it. When the project has gone unused that long, the app deletes them and leaves the project in place. The two keys still work separately, one on the project's chats and one on its tasks, which means the chats can disappear first. Versions before 20.10192.0 judge every chat and task by its own idle time, even in a project that is in use.

Examples of project use include:

- sending a message in one of its chats or tasks
- opening one of them, or the project's page
- changing the project's name, instructions, or folders
- adding or removing a file in the app
- a run of one of its scheduled tasks

Two kinds of activity don't count. Code sessions aren't use of the project, and neither is an edit that another program makes to the project's files.

Runs of scheduled tasks follow their own rule. Although a run counts as use of the project, the app deletes each run according to that run's idle time, even while the project is busy. The exception is where project chats are on: there the runs stay with the project's other tasks.